Models missing from the `allowed_modes` check, the `bedrock-mantle` lookup of the retention modes a model permits, still need verifying before an AWS account serves end customers with zero data retention (ZDR). Once the account's mode is `none`, try a request against each of those models on Amazon Bedrock. Getting a response confirms ZDR use for that model. The other outcome requires putting the earlier mode back and reaching your Anthropic account team, and it appears as a `ValidationException` concerning the retention mode.